Higher accuracy from an application built with the Claude API generally comes more easily when Claude has only one subtask to concentrate on. A developer can arrange this by splitting a large job into far smaller and more specific pieces, then giving each piece its own step in a series of calls defined ahead of time. That narrow focus per step allows more precise work, and the architecture that provides it is the workflow.